Redundancy is second nature to the sysadmin at a landscaping company, so she creates two AWS KMS keys, a primary and a spare, for the firm's Claude Enterprise organization. Her plan is to register both, watch what happens and back out if staff complain.

Customer-managed encryption keys (CMEK), the feature that encrypts Claude data under a key you control, don't work that way on Claude Enterprise. You can add only one key, and it applies to the whole organization. Adding it can't be undone: the key can't be removed from the organization or replaced, and if it is deleted, Anthropic can't recover the data it protects.

Adding the key also turns off or changes some features for every user. To see the effects before committing the real organization, she should try CMEK in a separate organization.